The `limit` field in the search input of the Claude API tool search tool controls how many matching tools one search can return. Claude sets it when it calls the search, and the value can be any integer from 1 to 10,000. Without it, a search of the tool catalog returns up to 5 matching tools.